**Worked example: adding a custom model to a self-hosted Managed Agents server**

A team runs self-hosted Claude Managed Agents and wants agents to use a model with the ID `acme-sonnet`, which isn't in the server's built-in model catalog. The catalog is changed through `models.settings`, a map keyed by model ID that exists only in the YAML settings file and has no default. An entry either modifies a catalog model, where omitted fields keep their built-in values, or adds a new model, as this one does.

```yaml
models:
  settings:
    acme-sonnet:
      fast_supported: false
      max_tokens: 32000
pricing:
  models:
    acme-sonnet:
      input: "3"
      output: "15"
```

`fast_supported` states whether the model accepts `speed: "fast"`. It is mandatory here. An added model may skip it only when its ID is a known model's ID plus a hyphen and further text, and `acme-sonnet` doesn't have that form. The team could also set `inference_geo_supported` to declare whether the model accepts `inference_geo`.

`max_tokens` is the value sent on every model call, and it may not exceed the model's output limit. Had the team omitted it, this added model would get `64000`. That default doesn't apply to IDs built from a known ID, a hyphen and more text.

The `pricing` block makes session budgets possible. A session can't have a budget when any of its models lacks a price, and an added or mapped ID that doesn't begin with a known model's ID has to be given one. The figures are US dollars per million tokens, written in quotes.